Converting a dollar figure into a Claude Managed Agents session budget means multiplying by 100 and quoting the result. The budget is the session's hard spend cap at list price, available in USD only under the `managed-agents-2026-04-01` beta. So $5 becomes `"500"`, $25.00 becomes `"2500"` and $40.00 becomes `"4000"`. That integer string of cents is the `amount` field of `max_list_cost` in the raw HTTP body.

```json
"budget": { "type": "limit", "max_list_cost": { "amount": "4000", "currency": "USD" } }
```